**Putting a preferred level in configuration**

Viktor keeps his development setup in config files and dislikes preferences that live only in interactive menus. He has worked out how hard he wants Claude Code to work on his compiler project and wants that choice written down alongside everything else.

Claude Code offers two configuration routes for the effort level, the setting that tells the model how many resources to spend. Both cover the current and future sessions. The first is the `effortLevel` key in the settings file, which accepts `low`, `medium`, `high` or `xhigh`:

```json
{
  "effortLevel": "high"
}
```

The second is the `CLAUDE_CODE_EFFORT_LEVEL` environment variable, set to a level name or `auto`:

```
export CLAUDE_CODE_EFFORT_LEVEL=high
```

Max is absent from the `effortLevel` values. Claude Code keeps max session-only unless it is set through the environment variable.